**Briefing for Samsara Administrators: The Samsara MCP Plugin for Claude**

*What it is.* The Claude marketplace lists a plugin called Samsara MCP, which connects Claude to a user's Samsara account. Its listing says that users can handle day-to-day fleet operations from one place with it, drawing on live Samsara data in place of exports and spreadsheets.

*Your role.* MCP access has to be enabled by an administrator in the organization; this is a requirement for using the plugin. The listing also warns that usage may count toward the organization's Samsara plan and AI credits.

*Sign-in and visibility.* Each user signs in with a Samsara account through OAuth. What Claude can reach is set by that user's role-based permissions in Samsara. In the listing's words, "Claude only sees what you can already see in the Samsara dashboard." Data that a user's role hides in the dashboard is therefore also out of Claude's view for that user.

*What users can look up.* Within those permissions, Claude can look up vehicles, trailers, drivers and equipment. Those lookups include trips, utilization, engine data and fault codes.

*What users can follow.* On the operations side, the plugin lets users follow dispatch and routes, nearby assets, travel time, shipments, detention and dwell.

*Points to keep in mind.* An administrator enables MCP access, existing Samsara roles govern visibility, and usage may count toward the plan and AI credits.